A backend engineer named Tomás has a script that measures prompt size against api.anthropic.com. His team now uses Claude through Google Cloud (Anthropic managed), and he wonders where the project and the workspace belong in the request.

Both go in the URL path. Claude's Token Count API, which reports how many input tokens a Message contains without creating it, takes a POST request at this address on that platform:

```bash
curl https://claude.googleapis.com/v1/projects/$ANTHROPIC_GOOGLE_CLOUD_PROJECT/locations/global/workspaces/$ANTHROPIC_GOOGLE_CLOUD_WORKSPACE_ID/invoke/v1/messages/count_tokens \
    -H 'Content-Type: application/json' \
    -H 'anthropic-version: 2026-10-21' \
    -H "Authorization: Bearer $(gcloud auth application-default print-access-token)" \
    -d '{"model": "claude-opus-5-5", "messages": [{"role": "user", "content": "Hello, world"}]}'
```

The Google Cloud project follows `projects/`, and the workspace ID follows `workspaces/`. After those comes `/invoke`, and then the same `/v1/messages/count_tokens` ending that his old script used. Tomás sets the two environment variables and reads `input_tokens` from the response.